**Worked example: onboarding a customer with two accounts**

A ticketing company runs an MCP server and wants agents in Claude Managed Agents to reach it through workload authorization grants. These are short-lived JWTs, in beta and available by request, that identify an agent and its organization. Its new customer, Acme, has two accounts. The setup below happens once for each customer.

First, the company tells Acme which scopes to request, here `tickets:read`. Because a customer can hold several accounts, it also assigns each account an identifier, such as `acme-prod`, for Acme to set as `aud_tenant`.

Next, the company collects Acme's customer issuer, the Anthropic URL that identifies the organization running the agents. It uses a channel where it can confirm that the sender really is Acme, and it checks that the URL begins with `https://identity.anthropic.com/issuers/`. The full URL is stored against both of Acme's accounts.

Finally, Acme gets a way to decide what its agents may do: a single policy for every agent, or narrower access by workspace or agent ID.

When a grant later arrives, these records drive two of the verification checks. The `iss` claim must be an exact match for a stored customer issuer. The company also chooses to require that `tenant` match the customer. Claude Managed Agents gives every customer a unique issuer URL, but some other issuers serve many customers and tell them apart by `tenant`.

Since the company uses `aud_tenant`, a grant without it is rejected. If the value is `acme-prod`, the server confirms that this account belongs to the customer identified by `iss`, and then issues the token for `acme-prod`.